A crossword hint service keeps its Claude settings as plain Ruby symbols in a configuration file. The developer began writing a lookup table that converts each symbol into the SDK's matching constant, assuming the call would reject anything else.

The table is unnecessary. Enum parameters in the Anthropic Ruby SDK have a "relaxed" type, meaning they accept either an enum constant or its literal value.

```ruby
anthropic = Anthropic::Client.new
anthropic.messages.create(
  max_tokens: 1024,
  messages: [{role: "user", content: "Give a hint for 7 down."}],
  model: :"claude-opus-5-6",
  service_tier: :auto
)
```

The constant form of the same arguments is `model: Anthropic::Model::CLAUDE_OPUS_5_6` and `service_tier: Anthropic::MessageCreateParams::ServiceTier::AUTO`. Both forms are permitted. The difference is that constants preserve the tagged type information that Sorbet can use, so they are the option to pick when that information matters to the codebase.